Sofia committed a settings file at the top of the monorepo to keep Claude out of generated code for the whole team. It works for her, but teammates who launch Claude inside `packages/api/` report that Claude still opens those files.

Her approach is right in principle. In Claude Code, `Read` deny rules (entries in `permissions.deny` that block Claude from opening files) cover everyone in the repository when they are committed to `.claude/settings.json`. The catch is location: that file isn't inherited from parent directories.

The file belongs at the repository root if people start Claude there, and in each package's `.claude/` if they start from subdirectories. Sofia adds `packages/api/.claude/settings.json` and commits it:

```json
{
  "permissions": {
    "deny": [
      "Read(./**/*.generated.*)"
    ]
  }
}
```

She repeats this for each package that teammates start from.